**A pause in service during a config update**

A catering company hosts its Claude Enterprise MCP tunnel on a single Docker Compose machine that connects Claude to an order system. During a lunchtime config update, the machine took no new requests for a while, and the developer wonders whether he did something wrong.

The pause is expected with the standard procedure, which stops the tunnel client and recreates it together with the proxy. The host takes no new requests until the open calls end and the new tunnel client connects. Open calls get up to 60 seconds to end.

A separate no-gap procedure avoids the pause by starting a second Compose project from the same directory before the first is stopped. It has four conditions, covering the tunnel client limit, the services in `docker-compose.yaml`, certain settings in that file, and the Docker network that the MCP servers use.